**CAM path and feature path compared**

The quote-build skill in the Claude for Manufacturing plugin has two ways to derive machine hours from part geometry, the evidence that sits at rung 3 of its four-rung hours ladder. One uses Fusion toolpaths; the other uses formulas.

| | CAM path | Feature path |
|---|---|---|
| Runs when | Fusion is connected with its Manufacturing workspace, a confirmed geometry estimate has a `document_ref`, and cutting data is in the Plant context or a named Fusion tool library | A confirmed geometry estimate exists, with Fusion or without |
| Works from | The estimate's `setups` rows | The estimate's `features` rows, per operation |
| Cut time | Machining time read per op | Cut length ÷ feed, where feed = speed × chip load × flutes and spindle speed = SFM × 3.82 ÷ tool diameter |
| Chamfers | Effective cutting diameter or the plant's fixed feed | The same rule; nominal tool diameter is never used |

Because the CAM path depends on Fusion, a plant without Fusion Manufacturing gets the feature path alone, and the internal sheet states that. Before any Fusion call, the skill directs a reading of `design-space-explore/reference/cad-adapter.md`.

The feature path carries tooling assumptions. Tool diameter, flutes, stepover and depth of cut are named on each op, since the estimator's Gate 3 confirmation covered the operation list and not the tooling. It takes setup hours from the `Machine classes` table, counts tool changes as count × `Tool change min` (each with its basis tag), and sends outside-process lead times to the date check with no machine time.

Running both paths also shapes the range. Where both ran, they bound each other. Otherwise the range comes from the cutting data's own spread if the table gives one, or it is a single point. At rung 4, first principles, the range is whatever the named assumptions produce.